`onOriginalLanguageMsgReceived` and `onLiveTranscriptionMsgInfoReceived` are a pair of callbacks on `IClosedCaptionControllerEvent` in the Zoom Meeting SDK for Windows. The partner-built Zoom plugin's captions guide says the former is called when the original, untranslated message is received and the latter when a translated transcription message is received. Each takes one `ILiveTranscriptionMessageInfo*` argument.

```cpp
virtual void onOriginalLanguageMsgReceived(
    ZOOMSDK::ILiveTranscriptionMessageInfo* messageInfo
) override;

virtual void onLiveTranscriptionMsgInfoReceived(
    ZOOMSDK::ILiveTranscriptionMessageInfo* messageInfo
) override;
```